**Finding the selected managed source: use the terminal**

An administrator who wants to learn where a developer's organization-wide Claude Code settings are coming from needs a terminal on that developer's machine. Checking from the Claude Desktop Code tab doesn't work: the status card that opens there leaves out the relevant line. Start the Claude Code CLI instead, enter `/status`, and look for the line labeled `Setting sources`, which reports the managed source that Claude Code chose.